HubSpot Starter is the plan held by Okonkwo Mechanical, the sample HVAC company in the worked example for the social-content-engine skill in Anthropic's small-business plugin. According to the example, social staging is not available on that tier. The skill therefore uses its CSV path: Claude hands the owner a file with the dates, captions and images, which can be imported into Buffer or Later. Nothing publishes until the owner imports the file and schedules it.